Longer sessions look far worse than short ones on the dashboard of a screenwriting feedback tool running Claude Opus 5.5, because it tallies each response that reports discarded reasoning.

The tally inflates with session length. Under preserved thinking in `drop_block` mode, the Claude API drops a `thinking` block whose recorded conversation no longer matches the request and reports it in `input_transformations`. A block that fails once fails again on every later request that replays it. Take a ten-turn conversation with a single edit at turn 3: eight responses show entries, yet there is one break.

The counting rule is new dropped blocks per conversation, not entries per request. The dashboard should remember which blocks a conversation has already lost and count each only on first appearance. The `drop_block_probe.py` replay script counts this way.